Sofia, a backend developer, has a long train commute and only a tablet with her. She wants to learn how to let Claude call her company's APIs, but most tutorials she finds begin by cloning a repository and installing packages, which she can't do on the tablet.

The Claude Academy course at academy.claude.com/courses/build-an-mcp-server suits her situation, because there is nothing to download or run. It teaches building an MCP server, which connects Claude to an API using the Model Context Protocol, an open-source standard. The lessons follow one worked story: a fictional company builds an MCP server so that its staff can book meeting rooms by asking Claude. Sofia can follow that room-booking example on the train without setting up any environment.